**Pull request comments: a TypeScript commit counter for Claude Code usage**

The function under review totals one day of commits from the Claude Code Analytics API, an Admin API endpoint called here with `fetch` and a Console Admin API key.

```typescript
const base = "https://api.anthropic.com/v1/organizations/usage_report/claude_code";
const headers = {
  "anthropic-version": "2026-10-21",
  "x-api-key": process.env.ANTHROPIC_ADMIN_KEY!,
};

let commits = 0;
for (let page = 1; page <= 5; page++) {
  const res = await fetch(`${base}?starting_at=2025-09-08&page=${page}`, { headers });
  const body = await res.json();
  for (const r of body.data) commits += r.commits_by_claude_code;
}
```

**Comment 1.** `page` is not a page number. It is an optional string that takes the opaque cursor token from the previous response's `next_page` field, so the first request omits it.

**Comment 2.** A fixed count of five requests is a guess. Continue while `has_more` is `true` and stop when it turns `false`.

**Comment 3.** The commit count is nested. `commits_by_claude_code` lives in `core_metrics`, together with `num_sessions`, `lines_of_code.added`, `lines_of_code.removed` and `pull_requests_by_claude_code`. It counts git commits created through Claude Code's commit functionality, so label the chart that way.

**Comment 4.** The author proposed a deduplication step in case activity lands between requests. It isn't needed: the cursor encodes the last record's position, and a pagination session keeps a consistent data boundary, so records are neither repeated nor missed as new data arrives.

Revised loop:

```typescript
let commits = 0;
let params = new URLSearchParams({ starting_at: "2025-09-08" });
while (true) {
  const res = await fetch(`${base}?${params}`, { headers });
  const body = await res.json();
  for (const r of body.data) commits += r.core_metrics.commits_by_claude_code;
  if (!body.has_more) break;
  params = new URLSearchParams({ starting_at: "2025-09-08", page: body.next_page });
}
```